Token limits and feature support differ from one Claude model to another, and a program can query them instead of hardcoding them. Three parts of the response answer the question for every available model: `max_input_tokens`, `max_tokens` and a `capabilities` object. They come from the List Models endpoint of the Claude Models API, which appears in the API reference as the `models/list` method.